**To be safe, I'm sending `mcp-client-2026-09-15` and `mcp-client-2026-11-21` together so I can plug in an MCP server later in a Messages API chat. Is that the right setup?**

No, on two counts. A request should carry a single `mcp-client` header, so pick either `mcp-client-2026-09-15` or `mcp-client-2026-11-21`. That header also isn't enough by itself. Bringing an MCP connector server into a conversation that is already under way is a beta feature, and it needs `inline-tools-2026-09-15` as a second header. In the Python SDK, a valid pair passed to `client.beta.messages.create` looks like this:

```python
betas=["inline-tools-2026-09-15", "mcp-client-2026-11-21"]
```

Before settling on one of the two `mcp-client` versions, confirm that the platform you call Claude through accepts it.